A real estate agent has months of open-house sign-ins saved as leads. Before she starts asking an AI assistant about them, she wants to know two things: whether a casually worded question could alter her records, and what information the assistant would be looking at.

The Claude marketplace listing for Mojo — Pocket Capture, a connector for lead capture through QR codes, links and forms, addresses both. It describes the connector as "read by default" and says that every tool touching data is read-only. It also says the connector only ever sees the user's own captured leads and setup, never anything else. By the listing's account, then, her questions read her leads without changing them. The connector can also propose new capture forms and capture points, but those arrive in Pocket Capture as drafts, and nothing goes live until she approves them.